**Automatic and waiting messages in Claude Desktop SSH sessions**

Automatic messages and waiting messages let a connected Claude Desktop start work on an SSH host with no one at the device. An automatic message is one that no person sent, such as one from another session, and it can start a Claude Code engine again. A waiting message, one not yet sent, goes out at the next launch or reconnection. The host's unattended time limit (Linux, Claude Desktop 6.6395.0 or later) also ends this work, once no one has been connected for that long again.